`messages/listen` is the delivery channel for server-to-client notifications that SEP-2575 introduces to the Model Context Protocol (MCP), according to SEP-2567, created on 2026-03-11. It is relevant to resource subscriptions, whose lifetime in session-based MCP was tied to the lifetime of the session. SEP-2567 removes sessions, but it does not re-examine how long a subscription lasts under the `messages/listen` model.